**After upgrading self-hosted Claude Managed Agents on Docker Compose, the stack starts but the database is empty. What did I do?**

Look at how the database and volume names got into `.env`. If you typed in only `CMA_PG_USER` to silence the `required variable CMA_PG_USER is missing a value` error, or entered a wrong volume name, the stack starts with an empty database.

During an upgrade, recording those names is the job of `keep-names.sh`, a script in the new Compose directory. It reads the old containers and records your database and volume names in `.env`, which you then copy to the new directory. Manual entry has one exception: when the script's own error asks for database or volume names, add them, and add them to the old `.env`.